# How to report the run time of a background shell command (Python Agent SDK)

Suppose your agent starts a test suite as a Bash command with `run_in_background`, and you want to print how it ended and how long it took.

**1. Wait for the notification.** The Python Agent SDK emits a `TaskNotificationMessage` when a background task completes, fails or is stopped. The same class, a dataclass derived from `SystemMessage`, also covers Monitor watches and background subagents.

**2. Read the declared fields.** `status` is `"completed"`, `"failed"` or `"stopped"`. `summary` describes the result, `output_file` points to the task's output file, and `task_id` identifies the task. The message also has `uuid` and `session_id`, plus `tool_use_id` and `usage`, which are `None` by default.

**3. Take the duration from `data`.** The command's run time in milliseconds is stored under the `duration_ms` key of the notification's `data` dict. This key requires Claude Code v2.1.334 or later.

**4. Handle a missing value.** The Claude Code CLI leaves the key out when it couldn't time the command, for example when the command failed to start. Using `.get()` returns `None` in that case.

The handler below, shown without imports, accepts any message from the stream:

```python
def report(message):
    if not isinstance(message, TaskNotificationMessage):
        return
    ms = message.data.get("duration_ms")
    timing = f"{ms / 1000:.1f}s" if ms is not None else "not timed"
    print(f"{message.task_id}: {message.status} ({timing})")
    print(message.summary)
    print(f"Output: {message.output_file}")
```

A command reported as 4200 milliseconds prints `4.2s`, and one without the key prints `not timed`.